**Firewall host groups for Claude Desktop on 3P**

The firewall rules for Claude Desktop on third-party (3P) sort the hosts to allow into five groups:

- Always required hosts
- Inference provider hosts
- Hosts for updates, telemetry, and services
- Hosts for optional features
- Updates inside the virtual machine

Allowing these hosts on a firewall is different from the app's agent egress allowlist.